**Fields in a sample `user_profile.program_status_updated` body**

A `user_profile.program_status_updated` webhook payload on Claude Platform signals a possible change in a customer's Enterprise Frontier Safeguards (EFS) status. In this example, the outer object has `type` set to `event`, a `whe_` identifier, and a `created_at` timestamp. The event name, an `org_` organization ID, and the profile ID live in `data`, where `user_profile_id` and `id` hold the same `uprof_` value.

```json
{
  "type": "event",
  "id": "whe_8c1d3e7a2f9b4d6e0a5c7f1b3d9e2a4c",
  "created_at": "2026-11-20T17:02:41Z",
  "data": {
    "type": "user_profile.program_status_updated",
    "user_profile_id": "uprof_011CZkZCu8hGbp5mYRQgUmz9",
    "id": "uprof_011CZkZCu8hGbp5mYRQgUmz9",
    "organization_id": "org_011CZkZBj9RsYd3wNcHvKq6t"
  }
}
```